WG Member status in a Model Context Protocol (MCP) group has four entry requirements under SEP-2149 (Final, created 2025-01-15). The candidate needs sustained participation over 3 months and meaningful contributions in the form of code, spec text, reviews or documentation. An existing WG Member or a Lead must nominate the candidate. Finally, no Lead, Core Maintainer or Lead Maintainer may object within 7 days. The requirements apply to Working Groups (WGs) and to Interest Groups that adopt the WG Member tier.